Measured differences are sometimes smaller than the noise in the timings, and then the data cannot show whether a change helped a Claude API application. On other occasions the finding is simply that nothing should be altered. Both situations call for a plain statement and are treated as valid results. The statements are "can't tell" for the noisy case and "no changes recommended" for the other, and the `/claude-api latency-optimize` workflow of the claude-api skill requires them.